`CLINotFoundError`, `ProcessError`, `ResultError` and `CLIJSONDecodeError` are four of the error types that the Python Agent SDK raises, and all four are imported from `claude_agent_sdk`. A program catches them by placing its `async for message in query(...)` loop inside a `try` block. Catching `ResultError` requires Python Agent SDK 0.2.140 or later.

```python
import asyncio

from claude_agent_sdk import (
    query,
    CLINotFoundError,
    ProcessError,
    ResultError,
    CLIJSONDecodeError,
)


async def main():
    try:
        async for message in query(prompt="Hello"):
            print(message)
    except CLINotFoundError:
        print("Claude Code CLI not found")
    except ResultError as e:
        print(f"Error result: {e}")
    except ProcessError as e:
        print(f"Process failed with exit code: {e.exit_code}")
    except CLIJSONDecodeError as e:
        print(f"Failed to parse response: {e}")


asyncio.run(main())
```